**`session_id` inside `metadata.user_id`**

`session_id` is a key within `metadata.user_id` on the model requests that a chat makes in Claude for M365 (Claude for Excel, PowerPoint, Word, and Outlook). It holds an ID that the add-in keeps for each saved chat. Despite the similar name, it is a different identifier from `session.id`, the attribute on the spans sent to a custom OpenTelemetry collector, and the two values do not match.